A data engineer whose company has just given her access to Claude Code blocks out an afternoon for setup, expecting to write settings files before the tool does anything useful. That time isn't needed, because Claude Code requires no configuration first.

There are two ways in. She can sign in to Claude Desktop with her company account and open the Code tab, where Claude Code is built in. If she prefers the terminal, she installs the command-line tool and starts it in any repository:

```
curl -fsSL https://claude.ai/install.sh | bash
cd <your-repo>
claude
```

Whichever route she takes, the remaining step is to run `/init` once, which has Claude read the project. After that she is set and can hand it a first task.